**Exported the base URL, but my cURL command still names Anthropic's host**

*I set `ANTHROPIC_BASE_URL` for our self-hosted Claude Managed Agents server and then copied a cURL example for creating an agent. Won't the variable redirect it automatically?*

It won't. The official SDK and the `ant` CLI read the server address from `ANTHROPIC_BASE_URL`, but a raw HTTP request goes to the URL that is written in it. The cURL examples for the hosted Managed Agents service name `https://api.anthropic.com`, so edit the URL before you run one: replace `https://api.anthropic.com` with `$ANTHROPIC_BASE_URL`.

That substitution applies to any raw request to your server, including the one that creates an agent. Authenticate with your server API key, which a self-hosted server uses instead of a Claude API key.